The 4D Framework is the set of four interconnected competencies at the center of the Claude Academy course AI Fluency for Builders. The four are Delegation, Description, Discernment and Diligence. The course applies each one to real builder tasks, covering the range of work that begins with framing a customer problem and ends with shipping a product.